Nine dollars covers a million input tokens and a million output tokens when the batch rate is $1.50 for input and $7.50 for output per million. In the price table of the Message Batches API, Claude's asynchronous batch feature, that rate appears for a model with no retirement label, Claude Sonnet 4.6, and for two retired ones. The retired pair are Claude Sonnet 4, whose exception is Claude Models on Google Cloud (Google managed), and Claude Sonnet 4.5, whose exception is Amazon Bedrock (bedrock-runtime).